# Permissions for custom widgets in Claude for iOS

The widgets that Claude makes for iPhone and iPad (in beta on the Pro, Max, and Ultra plans) can get content in two ways, and only one involves a permission request.

In the first, the widget itself uses a connected app (a connector), your location, Claude, or an outside website. Such a widget waits until you tap "Allow" in the Claude app, and afterward it can use what you allowed even while the app is closed. One widget can use one connected app. If the "Allow" sheet says "Can read and make changes," a button in the widget can change things in that app, such as archiving an email. Claude can check a widget's actions for safety, and those checks count toward your usage limits. You're responsible for following the terms of the services involved, including limits on automated access.

In the second, an app's content arrives from a scheduled task or a chat, and the widget doesn't ask. A scheduled task can combine content from several apps and can use most apps connected to Claude, including ones connected later. Deleting the task stops new content. Deleting the widget removes its content from the widget, but copies may remain elsewhere, such as the chat where it was made.

Access to a connected app or to Claude can be withdrawn. Open the widget in Artifacts, tap "···," then "Permissions," and turn off the switch; for a connected app, tap "Pause widget and delete data." On the web, use the menu on its title, then "Details," then "Permissions." The widget stops at once on that device, and elsewhere when it next tries the app or Claude or when you open the Claude app. It then says "Update in Claude." Withdrawing a connected app also removes the widget's saved data.